**Q: I'm new to this and testing a Claude Code self-hosted environment on my own machine. How do I start the runner so it only handles my sessions, and will it keep running afterward?**

A: Lock it to the email address you use at claude.ai:

```bash
claude self-hosted-runner --environment-secret-file '/etc/claude/environment-secret' --base-dir '<writable-dir>' --lock-to-account '<your-email>'
```

Replace `<writable-dir>` with an absolute path dedicated to the runner. The subcommand needs Claude Code v2.1.224 or later, and self-hosted environments are in public beta on Team and Enterprise plans.

It won't keep running indefinitely. Started this way, the runner exits after serving one session. It doesn't exit after each turn, so the session stays attached after the first turn and you can send a follow-up. To serve more sessions, start the runner again each time it exits.